**Q: Once retrieval finds a matching chunk, Claude has everything it needs to answer, right?**

Not necessarily. In Retrieval Augmented Generation (RAG), your application splits a document into chunks and puts only the most relevant ones into the prompt that it sends through the Claude API. A known pitfall is that those chunks might not contain all the context Claude needs.

With a private document, Claude has no idea what the omitted parts say. Suppose a financial report is split into chunks such as Strategy Outlook, Balance Sheet and Market Data. If the prompt includes one of them and the answer depends on another, that information never reaches Claude. Weigh this risk against RAG's benefits, which include smaller prompts that cost less and run faster.